**Code review: an approval gate on the Ruby tool runner for the Claude API**

The change under review adds a denial step to a Ruby agent built on the Anthropic SDK's tool runner (beta), which runs tools and loops automatically. Inside `each_message`, when a tool call is rejected, the author takes over the turn by sending the assistant message and the results directly:

```ruby
runner.feed_messages(
  { role: "assistant", content: message.content },
  { role: "user", content: tool_results }
)
```

**Does it block the tool?** Yes. In Ruby, calling `feed_messages` this way within `each_message` stops the function from executing.

**Blocking issue: no turn bound.** The author relies on `max_iterations` to end the loop. In the Ruby runner that limit ignores taken-over turns, so repeated denials are never counted. Add a counter of your own, increment it at each `feed_messages` call, and stop at a chosen maximum.

**On the planned ports.** The author intends to copy the pattern to Java and TypeScript. Java is straightforward, since `runner.setNextParams(...)` takes over and the function doesn't run. TypeScript needs care: `runner.pushMessages({ role: "assistant", content: message.content }, { role: "user", content: toolResults })` blocks execution only if `toolResults` answers every call, and sending just the assistant turn lets the tools run.

**On final-answer detection.** Extra logic for spotting the last turn is unnecessary. The runner stops iterating when Claude stops calling tools, and its last yielded message is the answer. Most SDKs also have a one-shot form, named for example `runner.until_done()`, `runner.runUntilDone()` or `RunToCompletion()`, for code that needs no per-turn handling.